**After a run, can I see what the agent altered in its memories without comparing before and after by hand?**

The Console shows that for you. Open the Claude Managed Agents (beta) session in the Claude Console session viewer, which requires a Developer or Admin role, and choose the **Resources** tab in the Inspector side panel. For each memory store, it displays the memories in the store and the changes this session made to them.

The same tab answers related questions about the session's environment. It lists mounted files, repositories, and memory stores at their container paths, the files the agent wrote to `/mnt/session/outputs`, and the skills attached to the session's agents.